An apiary-supply wholesaler's order-note summarizer is built, its profile is created, and the founder has no idea whom to ask for the go-ahead. A larger competitor would call its Anthropic rep, but this company has never been assigned one.

The go-ahead in question is approval for Enterprise Frontier Safeguards (EFS) of the user profile that will cover the whole application on Claude Platform. Requests for that approval go to your Anthropic account team, and so does any follow-up on a request already made. A company without an account team contacts the Anthropic sales team at https://claude.com/contact-sales, which is this founder's route.

The same contacts serve both ways of getting a profile: an `application` user profile that you created yourself, or one that the Claude Console created or selected after a **No** to its question about end users.